Daniel, a newsroom editor, already uses an AI assistant by himself. A colleague suggests one that the entire desk could talk to at once, and he asks how that would differ from what he has.

Anthropic's term for this is "multiplayer agents," defined in its article "Building effective human-agent teams" (June 24, 2026) as AI models that work with many different humans at the same time. In two respects they resemble regular agents: they have their own memory and their own skills. The differences are that multiplayer agents have their own credentials and that they live in the places where work happens. At Anthropic, that means inside team collaboration tools like Slack. For Daniel's desk, such an agent would hold its own credentials and take part where the editors already work, rather than in one person's chat window.